# Configuration audit before rerunning MCP tunnel setup

Work through these items when a Claude Enterprise MCP tunnel's setup component has failed and your own configuration is the suspect.

**1. Identity values.** Open the tunnel's page in claude.ai beside your settings. On Helm they are `tunnel.id` and `tunnel.domain`. On Docker Compose they are `TUNNEL_ID` and `TUNNEL_DOMAIN` in `.env`, although the log still prints the Helm names, and each key of the `mcp-tunnel` Secret is a file in `data/`.

- For 404 `Tunnel not found`, compare the ID. Fix a mismatch, and on a match run setup with a new setup token.
- For `Each tunnel has its own domain`, compare ID and domain. When both agree with the page, setup stored a wrong value, so correct the stored domain or ID.

**2. Tunnel state.** A 400 for an archived tunnel means setting up a new one, because archiving can't be reversed. Should claude.ai answer **This organization already has the maximum number of tunnels it may create**, treat it like the limit of 10 tunnels. Remove an unused tunnel with the person who runs its stack, which archives it permanently, or ask your Anthropic account team about the limit.

**3. Certificate slots.** On a 400 with `maximum of 2 non-archived certificates`, make room for the new certificate authority (CA) by revoking an unused one. An install that still uses a revoked CA fails requests immediately.

**4. Encryption key.** If the 400 concerns a disabled or revoked customer-managed encryption key, have the key turned on again.

**5. Chart address (Helm).** After `this release runs chart 2.x, and this is chart 3.x`, staying on chart 2 takes the address with `mcp-tunnel`, whatever the install is called, and values without `tunnel.connectTokenSecret`.